An accountant who serves two small businesses asks Claude about yesterday's meeting and gets an authentication error from a meeting-ai tool. She also suspects that she is linked to the wrong client's workspace and wants to know how to change it.

Both problems belong to `meeting-ai-setup`, a skill included in the Meeting.ai plugin in the Claude marketplace. The plugin lets users record, read, and share meeting notes with Claude, and its listing names four cases for this skill: the user wants to connect Meeting.ai, is asked to sign in or authorize, sees an authentication error from a meeting-ai tool, or asks how to switch the workspace that the Meeting.ai connector uses.

Her error is the third case and her workspace question is the fourth. She can tell Claude about the error and ask how to switch the workspace.